**Choosing the wrong model for a credited retry**

Not every Claude model can redeem the token from a given refusal; the retry has to go to a model that is permitted as a fallback for that refusal. To stay on a model outside that set, remove the token from the request. To keep the credit, pick a permitted model instead. Sending the token to a non-permitted model under the fallback credit beta (`fallback-credit-2026-07-01`) yields a 400 with this message:

```text
fallback_credit_token: is not valid for model `{model}`
```